The `model` query parameter on `GET /v1/organizations/rate_limits`, the beta List Organization Rate Limits endpoint in the Claude API, is an optional string that filters the result to the single entry containing that model. Full model names work, and so do aliases. A 404 comes back in two cases: the model is not found, or it has no rate limits for the organization. Below, `MODEL` holds the name to look up.

```bash
curl "https://api.anthropic.com/v1/organizations/rate_limits?model=$MODEL" \
    -H 'anthropic-version: 2026-10-21' \
    -H "Authorization: Bearer $ANTHROPIC_API_KEY"
```